**Total beginner here. I don't even have a key for Claude's API yet. Will the Claude Academy API course assume I've already made calls?**

The Claude Academy course "Building with the Claude API" teaches those first steps itself. Its opening module, "Accessing Claude with the API", starts with lessons on accessing the API, getting an API key and making a request. After that first request, the module continues with multi-turn conversations, system prompts and temperature. Its last two lessons deal with response streaming and structured data. That makes eight lessons, and the module finishes with a quiz on accessing Claude with the API before the course turns to prompt evaluation.